Anthropic's Claude for Financial Advisors plugin defines, in its platform-analytics rules (partials/rules/platform-analytics.md), how one portfolio's risk relative to another is to be stated. The answer is the active risk that the connected analytics platform reports for that pair of portfolios, with tracking error given as an example of such a figure. The rules exclude an alternative outright: relative risk is never obtained by taking the two portfolios' volatilities and subtracting one from the other.